**Automating Payer Review: The Prior Authorization Review Skill**

Healthcare providers send prior authorization (PA) requests to health insurance payers, and a payer's professionals review each request against coverage policies. Anthropic's GitHub repository anthropics/healthcare contains a Claude Code skill for the payer's side of this exchange. It is named prior-auth-review-skill and lives in the folder plugins/healthcare/skills/prior-auth. The skill processes clinical documentation, validates medical necessity against coverage policies, and produces authorization decisions together with the rationale that supports them.

Its intended users are health insurance payer organizations of three kinds: Medicare Advantage, Commercial, and Medicaid MCOs (managed care organizations). The skill's SKILL.md file states two goals as its value proposition. One is to cut PA review time from 30-60 minutes to under 5 minutes. The other is to enable auto-approval for 40-60% of clear-cut cases. Both figures are the SKILL.md's own claims.

The work is divided between two subskills that run in sequence. Subskill 1, Intake & Assessment, validates the data, extracts clinical information and assesses medical necessity. Subskill 2, Decision & Notification, takes that assessment and generates the authorization decision along with a notification for the provider. What comes out at the end is called an Authorization Decision Package.

The skill's README limits how that output may be used. It says the skill generates draft recommendations only, that every AI-generated recommendation must be reviewed and confirmed by appropriate professionals before it becomes a final decision, and that the payer organization remains fully responsible for all final authorization decisions.